**Java SDK, multi-agent setup. Session creation returns 400 over an `ant__` tool name. Where could it be hiding?**

When you create a session, Claude Managed Agents (beta) refuses it with a 400 error if a custom tool prefixed `ant__` sits in any of three places:

1. The session's own agent, judged after any overrides.
2. An agent in the `predefined_agents` list of `subagents`.
3. An agent in the `predefined_agents` list of `workflows`.

In Java and PHP that list is called `predefinedAgents`. C# and Go spell it `PredefinedAgents`, under `Subagents` and `Workflows`. Go through every agent in those lists, and for each offender send an update whose `tools` has the tool renamed or removed. Sessions created earlier aren't affected.